A data analyst who normally builds charts by clicking through Datadog now has to express the same request as text for an API call. The datadog-api skill's reference, in Anthropic's claude-tag-plugins repository, gives the metric query syntax:

```
space_agg:metric.name{tag:val, tag2:val2} by {group}.rollup(method, interval)
```

Reading from the left, he starts with a space aggregator, which is one of `avg`, `sum`, `min`, `max` or `count`. The metric name follows, then tag and value pairs in braces, a grouping after `by`, and a `rollup` with a method and an interval. His habits from the interface carry over, because arithmetic such as `a / b * 100` and functions such as `rate()`, `diff()` and `ewma_10()` work as they do in the Datadog UI. The finished string goes into the `query` parameter of `GET /api/v1/query`.